An office manager at a publishing house looks after the company's Claude Enterprise workspace alongside a dozen other duties. Her director wants basic spending controls in place, and she asks how much of her afternoon that will take.

According to Anthropic's webinar "Scaling Claude with Cost Controls," the answer is 15 minutes. Under the heading "Set up in 15 minutes," the webinar lists three things: model defaults and entitlements, per-teammate spend visibility, and plain-English cost answers from Analytics Chat. The 15-minute figure is Anthropic's claim and applies to those three items. The webinar also covers usage and cost reporting through the Analytics API, but that is not among the items listed under the 15-minute heading.

To learn the steps, she can watch the webinar on demand. It lasts 45 minutes and demos important settings throughout.